# Subscription acknowledgments and tool list changes in MCP 2026-07-28

In version 2026-07-28 of the Model Context Protocol (MCP), a client asks for change notifications by opening a `subscriptions/listen` stream with a filter that names the notification types it wants. The server replies with a `notifications/subscriptions/acknowledged` notification, whose parameters have the type `SubscriptionsAcknowledgedNotificationParams`:

```ts
interface SubscriptionsAcknowledgedNotificationParams {
  _meta?: NotificationMetaObject;
  notifications: SubscriptionFilter;
}
```

The `notifications` field is required. The `_meta` field is optional and is inherited from `NotificationParams`.

What comes back in `notifications` is the subset of the requested types that the server agreed to honor. Only types that the server actually supports appear in it. When a client requests something unsupported, for example `promptsListChanged` from a server that has no prompts, that type is omitted from the set.

One of the notifications a client can request is `ToolListChangedNotification`, which tells the client that the list of tools the server offers has changed. It travels from server to client and is optional. Delivery has two conditions: it arrives only on a `subscriptions/listen` stream, and only when the client requested it through the `toolsListChanged` filter field.

The message itself is small. It has `jsonrpc: "2.0"`, `method: "notifications/tools/list_changed"` and an optional `params` of type `NotificationParams`. In this example, `_meta` carries the subscription ID:

```json
{
  "jsonrpc": "2.0",
  "method": "notifications/tools/list_changed",
  "params": {
    "_meta": {
      "io.modelcontextprotocol/subscriptionId": "listen-1"
    }
  }
}
```

The value `listen-1` under `io.modelcontextprotocol/subscriptionId` identifies the subscription that the notification belongs to.